**Q: Last night's log has a `stage=resumed` failure followed by `SESSION-FILE-CLEARED: next run reviews cold`. Do I have to repair something by hand?**

That line needs no alert beyond the one for the failure itself, because the next cycle rebuilds the baseline with a cold, full review. The Claude Cookbook's `scheduled_review.py` (Python Claude Agent SDK) prints it and exits 1 when a resumed run fails with `subtype=error_during_execution`.

The most common cause is a saved session that no longer resumes, usually because its transcript under `~/.claude/projects/` is gone. A transient connection failure lands on the same path, though, so the message doesn't prove the transcript was lost. The script accepts one cold rebuild in that case as the price of healing itself.